**`thinking: {"type": "enabled"}` on Claude 4.7 and later**

The `enabled` thinking type requests extended thinking in the Claude API. Claude 4.7 and later models don't support extended thinking, so a request to any of them that carries this value fails with a 400 `invalid_request_error`:

```text
"thinking.type.enabled" is not supported for this model. Use "thinking.type.adaptive" and "output_config.effort" to control thinking behavior.
```

The replacement is adaptive thinking, sent as `thinking: {"type": "adaptive"}`. As the message says, `output_config.effort` is the setting to use alongside it for controlling thinking behavior.